**How a Bundle reaches a channel directly or through its workspace**

A Slack channel can get a Claude Tag Bundle (a named set of access) through its own attachment or through one on its workspace, which extends to the workspace's channels. The beta Claude Tag API for Claude Enterprise organizations represents a direct attachment like this:

```json
{
  "type": "slack_channel",
  "id": "btgt_011CZkZpBv9yQd6wKhAr8MnU1CZkZwPd5fSj8tMxUr3ZcH",
  "slack_channel_id": "slch_011CZkZmRt4vNq8sHbYw2KdX",
  "created_at": "2026-10-19T16:21:44Z"
}
```

The workspace form has type `slack_workspace` and an `slws_` value in `slack_workspace_id`. Both are Bundle targets, marked by `btgt_` IDs, and together they give only a partial picture of Claude's access.